**Q: I assumed that as a non-lawyer I'd only get the one-page attorney brief from `/ip-legal:fto-triage`, with the detailed analysis held back. Is that how it works?**

No, you get both. The freedom-to-operate triage skill in Anthropic's claude-for-legal ip-legal plugin tells Claude, when the Role is Non-lawyer: "Deliver the full triage memo alongside the brief. Do not withhold the analysis."

A caution comes with the memo. Claude is instructed to flag that the triage itself is a privileged research document and should not be forwarded to non-attorney third parties. The memo also remains a research triage rather than legal advice, and patent counsel needs to evaluate before you act on it.